# How to lay out Claude Code configuration in a repository

**1. Create the `.claude` directory.** Put `.claude/` at the project root. Claude Code reads project-scoped configuration from it: settings, hooks, skills, subagents, and rules. Your user-level defaults live separately, at `~/.claude/`.

**2. Write CLAUDE.md.** This markdown file carries persistent instructions for Claude, such as project conventions, architecture notes, and "always do X" rules. Every session loads it at the start, as a user message that follows the system prompt, and the project-root file is re-read from disk after compaction (the summarization of a long conversation).

**3. Pick its scope.**

| Scope | Location |
|---|---|
| Project | `./CLAUDE.md` or `./.claude/CLAUDE.md` |
| User | `~/.claude/CLAUDE.md` |
| Organization | managed policy |

These files don't override one another. Claude Code concatenates all the ones it discovers into context, from broadest scope to most specific.

**4. Check for an existing AGENTS.md.** AGENTS.md is a markdown file of project instructions for AI coding agents, and Claude Code can load it in place of CLAUDE.md. On v2.1.277 or later, Claude reads it as project instructions when the repository has no CLAUDE.md. The **Project instructions** setting in `/config` switches to reading both files or only `CLAUDE.md`. Some sessions can't read `AGENTS.md`, so import it from a `CLAUDE.md` there.

**5. Add your own commands.** A command is a reusable instruction that you invoke by typing `/name` in the prompt, alongside built-in ones such as `/clear`, `/model`, and `/compact`. Define yours as files in `.claude/commands/`, or install them from a plugin. When a command has several steps, package it as a skill, which is the recommended way.